Replacing and clearing are the two outcomes of sending instruction text for a Claude Tag Bundle (a named set of access, identified by a `capp_` ID). New text takes the place of the old, so anything worth keeping has to be part of what is sent. An empty string removes the instructions, as the Python example shows. Both go through the `instructions` keyword of `bundles.update` in the Claude Tag API, a beta available only to Claude Enterprise organizations.

```python
client = anthropic.Anthropic()

bundle = client.beta.organization.claude_tag.bundles.update(
    "capp_011CZkZjLP1cWxj5EtMmdgbq",
    instructions="",
)
```